**No Bundle was attached to this channel directly and Claude Tag read-only mode is on, but Claude has a Bundle's access there. Where should I look?**

Check your channel rules. A channel rule applies one Claude Tag Bundle in many channels at once, and read-only mode doesn't cover these rules. A person who sets one can give Claude that Bundle's access in a channel, even though attaching an ordinary Bundle to the channel by hand would be refused.

This is one of several reasons that the mode isn't a complete lock on Bundle access. Attaching a Bundle on the Slack defaults is also allowed. The mode belongs to the Claude Tag API, in beta for Claude Enterprise organizations only.